**Q: Our org already has a federation rule for tunnels. Can a second MCP tunnel point at an existing rule, or is a fresh one forced on me?**

You can select an existing rule, provided it has the `workspace:manage_tunnels` scope. When you create an MCP tunnel in the Claude Console (MCP tunnels on Claude Platform are in research preview), turning on **Set up programmatic access** reveals a **Federation rule** picker with two options: choose an existing rule with that scope, or click **Create federation rule** to make one inline.

The rule is part of Workload Identity Federation, which lets your tunnel stack mint short-lived API tokens from your identity provider. Whichever option you take, the rule's service account must be added to the workspace where the new tunnel lives.